**Locking yourself out on purpose to prove the allowlist works**

To see a block happen before rolling out widely, make your own Claude for Government tenant the disallowed one for a short time. Put a tenant ID that is not yours, in valid format, into the proxy's allowlist. A browser sign-in to your tenant through that proxy should stop at "This account isn't permitted from this network", and a direct API call should get HTTP 403 with the code `tenant_restriction_violation`. Those results confirm that the tenant restriction, carried in the `Anthropic-Allowed-Tenant-Ids` header, is blocking access.